The `mcp-proxy` log command for a Docker Compose install of a Claude Enterprise MCP tunnel is meant to be repeated. While switching to a certificate authority (CA) that setup added, run it from the deployment directory until the proxy reports the reload:

```bash
docker compose logs --since 1h mcp-proxy
```

Look for `TLS certificate reloaded` and read its time. The entry counts only if that time is later than the setup run. After 2 minutes without it, create the proxy and tunnel client containers again.